`ant apply` is the command of Anthropic's `ant` CLI that syncs Claude Managed Agents definitions kept in files. The recommended practice is to define both agents and environments as version-controlled files and sync them with this command. A PHP application then works with the stored agent ID when it creates sessions. Creating agents in PHP code with `$client->beta->agents->create()` remains available for cases where provisioning has to be programmatic.

```bash
ant apply
```